`stop_reason: "model_context_window_exceeded"` means that generation stopped because it reached the model's context window limit. On Claude 4.5 models and newer, the Claude API accepts a request whose input tokens plus `max_tokens` add up to more than the context window size, and returns this stop reason if generation then hits the limit. The input alone must still fit, since oversized input produces a 400 `invalid_request_error` on every model.